**Q: We have repos on Azure DevOps, GitLab with subgroups, and an SSH server. Which addresses will Claude Code clone as plugin marketplaces?**

All three work. `claude plugin marketplace add` creates a `git` source for these forms:

- `user@host:path[.git][#ref]`, cloned over SSH.
- An `http://` or `https://` URL ending in `.git`, optionally followed by `#ref`, or containing `/_git/`. Azure DevOps URLs are cloned this way.
- `https://github.com/owner/repo` or `https://gitlab.com/namespace/project`, or their `http://` versions. Claude Code appends `.git` before cloning.

Nested subgroups on `gitlab.com` are cloned too:

```bash
claude plugin marketplace add https://gitlab.com/group/subgroup/project
```

Any other `http://` or `https://` URL is fetched as a `marketplace.json` rather than cloned.